**People say Agent Skills use "progressive disclosure." What does that look like for one real request?**

It means that Claude loads only what the current task requires, and the filesystem-based model of Skills makes that possible. Take this Skill:

```text
bigquery-skill/
  SKILL.md        (overview, points to reference files)
  reference/
    finance.md    (revenue metrics)
    sales.md      (pipeline data)
    product.md    (usage analytics)
```

A user asks about revenue. Claude reads `SKILL.md`, spots the pointer to `reference/finance.md`, and calls bash to read that one file. Both `sales.md` and `product.md` stay on the filesystem, using zero context tokens until a task needs them.